**What users set up again in Claude Enterprise**

Several things need manual work after Claude Desktop moves from a cloud provider to Claude Enterprise. A user recreates remote connectors, re-adds plugin marketplaces that didn't come across, and supplies any sign-ins or keys that extensions and plugins call for. Installing the desired plugins is also the user's job, done from whichever entry the sidebar displays: **Customize > Plugins** or **Plugins**.